A session webhook from Claude Managed Agents can show the same value, such as `session_01XYZ...`, in two fields of its `data` object, which raises the question of which to read. The right choice is the field whose name states the resource: `data.session_id` for a session, or `data.vault_credential_id` for a `vault_credential.refresh_failed` event. The generic field, `data.id`, is deprecated, and a handler that still looks up resources with it should move to the named field.